**Making sure the fallback answer still includes thinking**

To keep thinking when a refused Claude request is handed to another model by the SDK, state it on the request itself:

```json
"thinking": {"type": "adaptive"}
```

Without that field, the retry follows whatever the fallback model does by default. With Claude Opus 4.8 as the fallback, that means an answer produced with no thinking. This applies to retries from the beta client-side refusal fallback middleware, which leaves an omitted `thinking` omitted.